A newly hired sales development rep has been handed a large company to pursue. He does not know what the company cares about, how to pitch to it, or whom to email first. He asks what an AI research assistant would actually give him.

In Tome's AI sales assistant, as Anthropic's case study describes it, Claude analyzes internal sales and marketing data together with financial filings, websites and news, and generates four things:

- A concise summary of the target account
- Identification of the account's key strategic initiatives
- Recommendations for positioning the product based on those initiatives
- Suggestions of key decision makers to contact

For the rep, the summary and initiatives cover what the company cares about, the positioning recommendations cover the pitch, and the suggested decision makers cover whom to reach.